# Worked example: from final tests to a cloud host for a Zoom Team Chat bot

A developer has built the sample bot from the chatbot setup example in the Zoom plugin's team-chat skill, a partner-built part of Anthropic's knowledge-work-plugins repository. The bot answers the slash command `/mybot` and runs locally behind ngrok, which exposes her server at an HTTPS URL.

She begins the example's four-item testing checklist with `/mybot ping`, expecting "Pong! 🏓", and the bot doesn't respond. For that symptom the example's troubleshooting table says to check that ngrok is running and that the URL is correct. She finds ngrok stopped, starts it, confirms the URL and receives the expected reply.

Three items remain. `/mybot help` brings up the help message. `/mybot demo` shows buttons, labeled Option A, Option B and Cancel in the sample code. A click on a button makes the bot send a confirmation message, such as "✅ You selected Option A". Had the bot's messages not been sending, the table would have pointed her to the Bot JID (the bot's identifier) and the Account ID, both of which need to be correct.

Next she chooses a host from the five options that the example names: Heroku, AWS Lambda, Google Cloud Run, Digital Ocean App Platform and Vercel, the last with serverless functions. She picks Google Cloud Run. The example's requirements apply whichever option is chosen. Production needs an HTTPS endpoint, and its URL must be publicly accessible. She also has to replace the ngrok address in Zoom Marketplace by updating the Bot Endpoint URL, where Zoom sends the bot's events, to the production URL.